**Q: What should I actually be weighing when I decide whether Finance or Support gets a given Claude surface in Claude Enterprise?**

Two questions carry most of the decision. A surface here is a place where members use Claude, for example Claude chat, Claude Cowork or Claude Code. First, ask whether that surface would change how the group does its everyday work. Second, ask whether your rollout objective gives you a reason to hold the surface back for now. That second question usually takes one of two forms: you want to pilot Claude with a single team before other members get access, or a review has to finish before a particular group receives the surface.